Analytics Agent, Atlan's plugin in the Claude marketplace, works in steps that Atlan's listing describes. First the plugin extracts the context held in a user's dashboards and past queries. It then adds detailed information to that context and validates it. After that, the user stores the context locally or saves it to Atlan Trident, asks it questions and builds a dashboard.